A veterinary nurse has been using Claude on the clinic's desktop computer and wants it in her pocket for drafting feeding notes between kennel rounds. She carries an iPhone and does not know where to get the official app.

The product that fits is Claude for iOS, Anthropic's Claude app for iOS devices, and it comes from the App Store. Installation takes three steps:

1. Open the App Store on the iPhone.
2. Search for "Claude by Anthropic".
3. On the app listing, select "Get" to start the download.

Her phone needs iOS 18.0 or above, the versions that Claude for iOS supports. If the search does not turn up the app, she may be in an unsupported region, or her device or iOS version may be unsupported.